**Working folder for an on-call handoff in Claude Cowork**

The working folder is the folder that Claude Cowork reads from and writes to during a task. For an on-call handoff, drag three files into one folder: your handoff template, last week's brief and the runbook index. Then point Cowork at that folder, for example `Platform / Oncall / 2026-W17`. Cowork reads the template from there, and it writes both the new brief and the watch-list back to the same folder.